**How long each MCP tunnel container gets to stop, and in what order**

The reference configs for a Claude Enterprise MCP tunnel give the tunnel client a `drain_timeout` of `60s` and the proxy a `shutdown_timeout` of `30s`. Docker Compose is set to a longer figure in each case: 70 seconds on `tunnel-client` and 35 seconds on `mcp-proxy`, through the key `stop_grace_period`. As for order, the client goes down before the proxy does, and a proxy restart brings a client restart with it. That behavior comes from the client's `depends_on` entry, `mcp-proxy: {condition: service_started, restart: true}`.